**Changing a main-checkout file while Claude works in a worktree**

Suppose a Claude Code session is isolated in a git worktree (for example, one started with `--worktree` and without `--tmux`) and a file in your main checkout needs an update. Edit that file by hand, or open an interactive session in the main checkout. Claude's attempt from the isolated session through `Edit`, `Write` or `NotebookEdit` gets blocked, because Claude Code's file-edit isolation check refuses those three tools when they point at a path in the main checkout.